**Q: Since it's a legal plugin, I expect employment-legal's `policy-drafting` skill to produce contract-style wording. Is that so?**

The opposite. This skill in Anthropic's claude-for-legal repository says employees should understand the core policy without a lawyer, and it tells Claude to avoid "heretofore," "notwithstanding" and nested exceptions, because the document is a handbook policy, not a contract.

The core policy is the single text that applies everywhere, and it has five parts:

- **Purpose:** one sentence on why the policy exists.
- **Scope:** who it applies to.
- **The rule:** what is required, permitted or prohibited.
- **Process:** how to request, who approves, what happens if.
- **Questions:** who to ask.